**Q: I have three ideas for speeding up my Claude API app. Does timing each one mean running my entire eval?**

No. Choose the cheapest measurement that is able to detect the change you're testing. If the change alters what the model sees or writes across a task, you need the whole eval, meaning your project's set of test tasks scored for quality. For prompt caching, a shorter prompt or a per-call setting, one request shape is enough to see the timing effect: you time that single kind of request with a probe. The shortcut covers timing only. A change timed on one request shape still goes through the eval before anyone calls it a win.